When Excel runs out of memory while several workbooks are open, the remedy is to open Excel in a new instance, since workbooks within a single instance all share one process. Two habits limit the load in the first place for people using Claude for M365: keep open only the files currently in use, and handle large files one at a time.